The gotchas file of the hiring-screener skill, in Anthropic's small-business plugin, catalogs screening mistakes and pairs each with a better approach. Its "good" example of presenting a ranking uses sample candidates and reports their scores on the rubric, the weighted criteria used for screening, together with a trade-off:

```
"Ranked by the rubric: Marcus 89, Dana 84, Priya 81. Evidence on each below.
Dana scores lower on rooftop specifically but higher on customer contact,
which you weighted at 20 — worth a look if that's the bigger gap on the crew."
```

Whether customer contact is the crew's bigger gap is a question the example leaves for the owner to answer.